**The `starter-webflux-server` example**

`starter-webflux-server` is a Spring AI example that demonstrates how to create an HTTP-based Model Context Protocol (MCP) server in Java with the WebFlux starter. It is in the spring-projects/spring-ai-examples repository, under `model-context-protocol/weather/starter-webflux-server`. The example shows how to define and register all three MCP capability types through Spring Boot's auto-configuration: Tools (functions the LLM can call), Resources (file-like data clients can read) and Prompts (pre-written templates).